An organization's processes, rather than the tool itself, are the hard part once agentic coding moves from something individuals use to the default across a whole org. This claim comes from the description of a Code with Claude session on running an AI-native engineering org. Fiona Fung, Leader for Engineering and Product for Claude Code and Cowork, is the speaker for that session.